Call `sessions.events.list(session.id)` to learn the IDs of events that seeded a Claude Managed Agents session. Each entry of `initial_events` in the create request is validated and persisted in list order, with an ID assigned by the server, before the create call returns. The create response, however, does not echo those events, so listing the session's events is how a client reads them and their IDs back.